Of the three recurring jobs that Arjun, an online shop owner, had set up by messaging Claude from his phone, two went silent and one kept running. He is about to rebuild all three from scratch.

He should check first. Arjun created the jobs as scheduled tasks in Dispatch, the retired limited beta feature in Claude Cowork, and where each task lives decides what happens to it. Scheduled tasks created in Dispatch that are still on the computer stop running when Dispatch turns off for the account. Tasks that already moved to the cloud keep running.

Before setting any task up again, Arjun should review his scheduled tasks in Claude Cowork to see which are still active. Then he needs to recreate only those that stopped.